An office services developer at a design studio is building a lobby dashboard showing whether colleagues are available on Zoom and which shared hardware they use. She has standardized on the `:master` ending and cannot find matching permission strings for these calls.

The granular OAuth scopes reference in the partner-built Zoom plugin (anthropics/knowledge-work-plugins) explains the gap: several Zoom Users endpoints list only an unsuffixed scope and an `:admin` scope, with no `:master` form. A scope is the OAuth permission string for an endpoint. They include:

```
Get a user presence status            user:read:presence_status
Update a user's presence status       user:update:presence_status
Check a user email                    user:read:email
Check a user's PM room                user:read:pm_room
List a user's collaboration devices   user:read:list_collaboration_devices
Get collaboration device detail       user:read:collaboration_device
```

For her dashboard she uses these strings as shown or with `:admin` appended, as in `user:read:presence_status:admin`.